# Worked example: a jacket return with a corrected order number

A clothing shop's Python app answers return questions through the Claude API. The file opens by importing the SDK, creating a client, and defining the system prompt as a constant:

```python
import anthropic

client = anthropic.Anthropic()
SYSTEM_PROMPT = ("You answer questions about returns for a clothing shop. "
                 "Unworn items can be returned within 30 days of delivery.")
```

The app also defines its own helper, `ask`, which saves messages in a list and sends Claude the whole list. A customer, Leo, begins a chat, so the app creates an empty list named `history` and hands that same list to `ask` each time he writes:

```python
history = []

ask(history, "My rain jacket from order 4821 was delivered on November 2. "
             "It's unworn, but a size too small.")
response = ask(history, "Can I still return it?")
```

The second call depends on the first. Had the app sent only "Can I still return it?", Claude would not know what "it" means, because the Claude API doesn't remember earlier messages. With the list, Claude receives the jacket, the delivery date and the question together.

Leo now notices that he mistyped the order number. The app does not go back and fix his first message. That message stays in `history` as written, and the correction travels as the next message:

```python
response = ask(history, "I gave the wrong order number. The right one is 4812.")
```

Claude reads the original number and the correction in order.